In Aisha's newsroom prototype, an editor agent sent a note to "factchecker", a name that nobody had set up. The note vanished, and the editor was never told.

The `Hub.post` method in the Claude Cookbook's async multi-agent orchestration recipe (Python, asyncio) handles this case. The `Hub` is the shared object that holds every agent's inbox, wake-up event and status.

```python
def post(self, sender: str, recipients: list[str], content: str) -> list[str]:
    delivered = []
    for rid in recipients:
        if rid in self.status:
            self.inbox[rid].append({"from": sender, "content": content})
            self.event[rid].set()
            delivered.append(rid)
    return delivered
```

For each registered recipient, the method adds the message to the inbox and sets that recipient's event. It then returns the IDs that were reached. Unregistered names are skipped. The `send_message` tool compares the requested IDs with the delivered ones and returns `delivered to [...]; unknown: [...]`, so Aisha's editor would see "factchecker" listed as unknown in its tool result.